**`claude --debug` and a mod's tier in Claude Code**

`claude --debug` starts a Claude Code session whose debug log shows where an organization's mod, a plugin that runs code, has been placed. Search the log for the mod's id. A line reading `hooks module acme-guard@acme-tools loaded` with `tier prepend` means the mod counts as the organization's and runs first. If that line shows `tier user` instead, Claude Code is treating it as a user's mod, and a second line reports that the managed `prependPlugins` list skipped it:

```text
prependPlugins names acme-guard@acme-tools, which is not an enabled managed plugin with a hooks module; skipped
```